The `discover-brand` skill in Tribe AI's Brand Voice plugin for Claude Cowork states that "Every open question includes an agent recommendation." An open question is an ambiguity in the brand materials that the discovery agent could not resolve. The skill also sets the framing for these items: Claude is told to present them as "confirm or override" and not as dead ends.